"Desire paths" is the term Ramp Staff Software Engineer Austin Ray used for one of the two origins of Ramp's agent platforms. In Anthropic's "Office Hours with Boris Cherny" interview, he explained it as people expressing the want for the same sort of thing, or building the same thing separately, after which the platform team makes a solid version. The other origin is vision from the platform team about what Ramp is going to need when the model gets smarter. Ray described the result as a mix of both.